**Q: I've been building MCP servers for a while and want to propose a new annotation that marks how sensitive a tool is. Is there a community group that would give feedback on it?**

Yes, the MCP Tool Annotations Interest Group covers this. Its scope includes reviewing SEPs, the proposals used to change the Model Context Protocol specification, when they add new tool annotations or modify existing ones, and giving feedback on them. Its 2026-04-20 charter names trust/sensitivity, agency and model preferences as example topics and leaves room for others. Before drafting, look at SEP-1913, "Trust and Sensitivity Annotations", which was a Draft on the group's agenda at that date. The group's feedback is advisory, and the SEP process decides whether the specification changes.